Getting a coding agent to merge repeated code into one shared function can take a single line of prompt, though it costs tokens. When Anthropic tried that line with Claude Fable 5.2 on small coding tasks, output tokens grew about 70 to 80 percent and unrequested edits appeared, while consolidation of duplicates happened in about 75 percent of runs, against under 10 percent without it. The line, known as the ownership sentence, reads:

```text
You are the owner and long-term maintainer of this codebase, and its design is up to you.
```